**Q: My share source class for the Zoom Windows Meeting SDK is done. Which call starts the share?**

`StartShareWithPreviewEnabled`, called on the meeting's share controller. In the Zoom plugin's guide to sending raw data, the code asks the meeting service for an `IMeetingShareController*` through `GetMeetingShareController()`. It then creates the share source, meaning your implementation of `IZoomSDKShareSource`, the interface for a virtual screen share. The guide names its class `ZoomSDKShareSource`. The last step passes that object to the controller.

```cpp
IMeetingShareController* shareCtrl = meetingService->GetMeetingShareController();
ZoomSDKShareSource* shareSource = new ZoomSDKShareSource();
shareCtrl->StartShareWithPreviewEnabled(shareSource);
```